A company ships a help-desk assistant to several deployment targets from one codebase. A single request-level caching switch works in one environment and is refused in another, though the prompt is identical.

The switch is the top-level `cache_control` field, which enables automatic prompt caching for Claude requests. Automatic caching is not available on every model or platform. Where it is missing, the field is rejected, and only explicit markers on content blocks can be used.

The team checks availability for each model and platform, omits the top-level field where it is unsupported, and marks blocks directly:

```json
"system": [
  {"type": "text", "text": "<help-desk instructions>", "cache_control": {"type": "ephemeral"}}
]
```

To cache the conversation as well, their code adds the same marker to the last content block of the most recently appended turn on each request.